**Linux devices and native Entra sign-in**

Linux has no OS identity broker, meaning no operating-system Microsoft sign-in component for an app to call. An organization running Claude Desktop on 3P across Windows, macOS and Linux can therefore have only the Windows and macOS devices obtain Microsoft Entra ID tokens from the operating system instead of a browser or device code. The feature limited to those two platforms is called brokered sign-in.